Transparency questions about Claude usage on Claude Models on Google Cloud (Google managed) or on Amazon Bedrock go to the controls that each platform provides. A partner operates each of them, and content there produces no `anthropic_access` activity, the Compliance API event for a human view by an Anthropic employee. Partner-operated platforms are a stated exclusion from Access Transparency.